A real estate platform has Claude summarize building inspection reports by pointing it at each PDF's web address. The summaries work. When the developer adds a size check before each request, using the same content blocks, the check fails with `invalid_request_error`.

The cause is a difference between two endpoints. Claude's token counting endpoint, `/v1/messages/count_tokens`, doesn't support `document` blocks with a `url` or `file` source, although the Messages API accepts them. It does support base64-encoded PDFs, under the same PDF requirements as the Messages API.

To get a count, the developer reads the PDF's bytes, encodes them as base64, and builds the block with an inline source:

```json
{"type": "document", "source": {"type": "base64", "media_type": "application/pdf", "data": "..."}}
```

The encoded string goes in `data`, and the response reports the total in `input_tokens`.